Paying more than double for an improvement that might be noise is the outcome Anthropic recorded for one multimodel setup on the Claude Platform. Coding attempts ran at roughly 2.1 times the single model's cost, with around 1.4 additional calls each, and the small gain in score may have been chance. On chart reading the same setup lost quality. The setup is the advisor strategy, which pairs the working model with a second, advising model.